So that a teacher can read both their own script and the exact prompt students will work from, Anthropic's `k12-lesson-plan-creation` skill prints them together on teacher pages: `stimulus` blocks, if any, then the plain script, then a single "Students see" line. The script refers to the student text, as in "read the story in the box aloud", instead of repeating it. Scripts of more than two moves are easiest to glance at as a list of strings, shown one move per line. These parts come from the `teacher` and `student` facets of a faceted key in the `shared` block of `lesson.json`.